The thinking type `between_tools` doesn't survive a migration from Claude Sonnet 5.5 to Claude Opus 5.6, because Claude Opus 5.6 rejects it. Messages API requests to the new model should omit `thinking` or set its type to `"adaptive"`. The same move, among other changes, raises both input and output prices, introduces a data retention requirement, and lowers the default effort compared with Claude Sonnet 5.5.